Priya, a product manager, has decided against building something a customer requested, and she has to tell them. She has Anthropic's customer-support plugin (from the anthropics/knowledge-work-plugins repository) installed but does not know what to type to get a reply drafted.

The plugin's draft-response skill is called with a slash command followed by a plain description of the matter. Its argument hint is `<situation description>`, and the usage form is:

```
/draft-response <context about the customer question, issue, or request>
```

One of the skill's own usage examples matches Priya's case:

```
/draft-response Responding to a feature request we won't be building
```

The text after the command matters because Claude parses it to determine the customer, the type of situation, the urgency and the channel before it drafts anything.